The `UpdateComplianceSettings` action is required on both paths for enabling the Compliance API in Claude Platform on AWS, and the IAM principal must hold it on `Resource: "*"`. One path is the **Compliance API** toggle in the Claude Console, which also takes the Admin role. The other is a call to Update Compliance Settings made with AWS credentials. After enablement, the organization creates neither a Compliance Access Key nor an Admin API key.